Unpushed commits are not included by default in worktrees that Claude Code creates, as of release 2.1.133. Starting with 2.1.128, `EnterWorktree` had branched from local `HEAD`, but 2.1.133 brought a new default, `fresh`, that returned its base to `origin/<default>`. Users who want their unpushed commits carried into new worktrees choose the other value, `head`, which branches from local `HEAD`. The choice covers `--worktree`, `EnterWorktree` and agent-isolation worktrees, and it is made by setting `worktree.baseRef: "head"`.